**The call worked, and a blob of JSON came back from the Claude Messages API. Which part is the answer I show my users?**

Look in the `content` array. Claude's answer sits there as a block shaped like `{"type": "text", "text": "..."}`, and the `text` value is what you display. The surrounding object describes the message: `type` is `"message"`, `role` is `"assistant"`, `model` holds the model name, and `id` begins with `msg_`. Here is a response from `claude-opus-5-6` trimmed to those fields:

```json
{
  "model": "claude-opus-5-6",
  "id": "msg_013mHbppMPd2PrVJzGMZPt2D",
  "type": "message",
  "role": "assistant",
  "content": [
    { "type": "text", "text": "Here are some effective search strategies..." }
  ]
}
```

Note that `type` appears at two levels: `"message"` on the outer object and `"text"` on the block.